In mid-September 2026, an IT administrator at a logistics company with a Claude Enterprise plan heard that the app's layout was changing for some subscribers. She needed to know whether her staff would see it the next morning and how much warning she would get to update their training notes.

Anthropic's announcement of September 16, 2026, which merged chat with Claude Cowork (the separate place for bigger work), addressed this. The first rollout covered Pro, Max, and Ultra plans. For Enterprise, Anthropic said admins would hear from it at least 30 days before anything changed for their organizations, so she could plan around that notice period. Her brother, who used Claude on the Free plan, was covered by another promise in the same announcement: Team and Free plans would follow soon.